**We want to cut a session off from one of its MCP servers. On self-hosted Claude Managed Agents 0.20.0, can I just drop the server entry in a session update, the way I did before?**

Dropping the server entry alone isn't enough on 0.20.0. You have to make two changes together: take out the MCP server and take out its toolset, both within one update. An update that doesn't remove both comes back with a `400` error.

Pay attention to that error, because a failed update leaves the agent with the access it already had. If your code is revoking access, treat the `400` as a sign that nothing was revoked, then resend the update with the server and the toolset both removed.